**Retry or ask the administrator**

Whether an npm install is in progress decides the next step when a Claude Code background session won't start on Windows. While `npm install -g @anthropic-ai/claude-code` is swapping the binary, the failure is temporary, and a retry after the install completes resolves it. With no install running on Claude Code v2.1.212 or later, the question goes to the Windows administrator: does a restriction policy block the Claude Code executable? Both situations can show the same error code, `EUNKNOWN`.